# Briefing: names, institutions, symbols and the struck-down bars in `/clearance`

**Subject.** The `/clearance` skill in the ip-legal plugin (Anthropic's claude-for-legal repository) runs a first-pass trademark triage. Its knockout check screens a proposed mark for intrinsic problems, meaning defects in the mark itself. This briefing covers three of those bars, one legal note and the required output.

**Three bars, as the skill's table defines them.**

- *Primarily merely a surname* is flagged when the relevant consumer would read the mark as someone's last name.
- *False connection* covers a mark that falsely suggests a connection with a person, institution or national symbol. It is flagged when the mark invokes a specific, identifiable person or institution.
- *Prohibited matter* is flagged when the mark contains a flag, coat of arms, insignia or an element from another specifically prohibited category.

**Scandalous or immoral marks.** The skill notes that after *Iancu v. Brunetti* (2019) and *Matal v. Tam* (2017), the USPTO no longer refuses registration on those bases. It identifies false connection under §2(a) as the statutory bar that survives in this zone. Claude is told to apply that bar and to raise no flag under the bars that were struck down.

**What the output must show.** Each knockout category gets one of two entries: the words "no issue identified," or a specific flag with a one-line reason. A blank table of passes is not acceptable output, and the skill instructs Claude to assess each bar plainly: "Do not rationalize away a clear issue." An entry of "no issue identified" still does not make the mark clear, because the skill never concludes that and leaves the evaluation to a registered trademark attorney.